**I always assumed an agent should build the feature and add tests at the end. Is that the right order for Claude on a job that outlasts one context window?**

Reverse it. When a task spans multiple context windows, ask Claude to create the tests before it starts the work itself. Also ask it to keep track of those tests in a structured format, for example a file named `tests.json`. The payoff is a better long-term ability to iterate, which is what a multi-window task depends on. A single tracked entry can be as small as this:

```json
{ "id": 3, "name": "api_endpoints", "status": "not_started" }
```

Put both requests in your prompt: tests first, and a structured file that records them.